A code generator at a software vendor scaffolds API clients from a template, and for every resource it produces `list`, `next_page`, `get_one` and `summary` methods. Pointed at Claude's security control results, three of those four methods have nothing to call.

The Security posture endpoint of the Compliance API is a single read:

```
GET /v1/compliance/organizations/{organization_id}/security_posture
```

One call covers one organization, and the response is not paginated, so the `controls` array arrives whole and `next_page` can be deleted. The endpoint also has no subresources: there is no path for a single control and none for a summary.

The vendor's client can offer those conveniences locally. To show one control, it fetches the full response and picks the entry by `id`, such as `sso_enabled`. To show totals, it counts entries by `rating`. Covering several organizations takes one request for each.